CSS-only animation is the preferred route wherever it is possible, according to the frontend prompt guide in Anthropic's AWS re:Invent 2025 demo. If an effect does require JavaScript, Claude is told the script should be concise and modern. Effort should go to high-impact animations that improve the visual experience. These rules appear under the `<use_animations>` tag in `prompts/FRONTEND_AESTHETICS_GUIDE.md`, part of the archived repository `anthropics/riv2025-long-horizon-coding-agent-demo`.